**Reading Claude Tag Bundle refusals by status code**

A Bundle in Claude Tag holds instructions, repositories, plugins, credentials, and domain entries. The Claude Tag API, a beta for Claude Enterprise organizations only, refuses some Bundle requests. The following table covers five of those refusals.

| Status | Error code | Cause |
| --- | --- | --- |
| `400` | `plugin_limit_exceeded` | A request that adds a plugin holds more than 200 distinct plugin IDs. |
| `400` | `bundle_on_call` | The request changes the contents of the on-call Bundle. |
| `403` | `compliance_configuration_restricted` | One cause is a restricted compliance configuration, such as zero data retention. |
| `403` | `remote_sessions_not_enabled` | A request that adds can get this when the organization isn't enabled to run Claude's sessions in the cloud. |
| `503` | None listed | A request that adds gets this on every try when the organization stores its data outside the US. |

Each refusal leaves different requests open. The plugin limit doesn't stop you from sending a list longer than 200 back unchanged or shortened. The on-call Bundle, which claude.ai attaches during an on-call setup, can still be listed and read. An organization with data outside the US, or without cloud sessions, may send requests that only remove. A restricted compliance configuration is stricter: a replacement of repositories or plugins that only removes gets the same `403`, as every `POST` does.

A `404` can also be a deliberate answer. Claude Tag manages some Bundles for itself, and the API neither lists them nor returns them on request. A channel's own Bundle is one of these. Claude Tag creates it for the channel, and people change it in claude.ai.